An incident-response bot for a hosting company runs on Claude Haiku 5.5. A review found two things that alter what earlier requests sent: a monitoring plugin that connects late and lands inline in the tool list on request 2, and a compaction step that condenses old log discussion. One engineer proposed deleting both.

Both break preserved thinking, the Claude API's requirement that replayed `thinking` blocks match the system prompt, tools and messages before them. The remedy, however, depends on intent.

The plugin's inline arrival is accidental, like a timestamp nobody needed in the system prompt, and that edit is removed outright. The compaction is deliberate, because the product relies on it; a user-invoked reset that starts a new conversation belongs to the same class. A deliberate edit is replaced by its append-only form, which leaves already-sent content unchanged. Where no such form exists yet, the team measures the loss and decides.